The RBAC Groups API, a part of the Claude API, is available to Claude Enterprise organizations only. The restriction covers Add RBAC Group Member, the endpoint at `POST /v1/organizations/rbac_groups/{rbac_group_id}/members` that adds a User to an RBAC Group. An organization that is not a Claude Enterprise organization cannot use that endpoint or the rest of the RBAC Groups API.